**Avoiding blocked actions in auto mode**

Blocked actions are the reason Anthropic tells one group of auto mode users to delete `CLAUDE_CODE_AUTO_MODE_SERVER=0`, a setting that switches off server-side safety checks. Those checks become mandatory for auto mode on February 16, 2027, and client-side checks stop working the same day. Removing the setting is paired with an update to Claude Code 2.1.345 or later. Both steps, listed in the December 18, 2026 notice and due before the deadline, are for self-hosted runners.